**Q: Under the second compliance template in the clinical-trial-protocol skill, a PI can never depart from the protocol without sign-off first, not even in an emergency, right?**

There is one exception. In the second template Statement of Compliance of this skill from Anthropic's anthropics/healthcare repository, the Principal Investigator assures that no deviation from, or change to, the protocol takes place without prior agreement from the Investigational New Drug (IND) or Investigational Device Exemption (IDE) sponsor and the funding agency, plus documented approval from the Institutional Review Board (IRB).

The requirement applies "except where necessary to eliminate an immediate hazard(s) to the trial participants." Outside that case, the sponsor's agreement, the funding agency's agreement and the documented IRB approval all come first.